**Audit, look back, scrub: one family of calls**

Three different needs come up when maintaining the persistent memory of an agent built on Claude Managed Agents. A developer may have to establish the author and time of a change. An older state of a memory may be worth reading again or bringing back. Sensitive content that was written at some point may have to be taken out of the historical record. All three are handled through the memory version endpoints of the memory store (beta), which operate on the immutable `memver_...` snapshots, with the redact operation covering the third need.